**Looking up registered buckets in the Claude API**

To see which of its own cloud buckets an organization has registered as External Storage, a developer can ask the Claude API for the list, which is ordered newest first. That beta call is List External Storage:

```
GET /v1/organizations/external_storage
```

When only a single record is needed, adding its ID to the path selects it. This second call is named Get External Storage:

```
GET /v1/organizations/external_storage/{external_storage_id}
```